**Q: For listing system statuses in Zoom Contact Center, I assume the scope is `contact_center:read:list_system_statuses:admin`. Correct?**

Not according to the granular scopes reference in the Zoom plugin, which lives in Anthropic's knowledge-work-plugins repository. That file gives the "List system statuses" endpoint this OAuth scope:

```
contact_center:read:list_system_statues:admin
```

Look closely at the resource name: it is spelled "statues," not "statuses." The endpoint's own name uses the ordinary plural, which makes the difference easy to miss. The list scope is also separate from `contact_center:read:system_status:admin`, which the same reference assigns to getting a single system status.